`stop_reason` `"refusal"` is the value that the Claude Messages API reports when a safety classifier has stopped a streamed response. It arrives on the `message_delta` event together with `stop_details`, an object that holds a `category` and an `explanation`. The `message_stop` event follows and ends the stream. This behavior is always on in the Messages API.